The non-promptable exception removes the need for Anthropic's Platform Zero Data Retention terms on offerings where end users, the outside people using your product, can't direct or prompt Claude. It takes effect only if your Anthropic account team confirms that non-promptable offerings are all you have. Three questions still go to the account team: how the zero data retention eligibility check applies to you, how to separate traffic, and how many user profiles you need.